Anthropic's January 2026 article on Austin Lau's marketing workflows lists four best practices for non-technical people building tools with Claude Code: start with small, repetitive steps; let curiosity drive the work; talk to Claude as if explaining a problem to a colleague; and build on resources that already exist. The article argues that non-technical employees are already subject matter experts who understand their workflows, feel the friction points and know what output they need, and that Claude Code gives them the ability to fix recurring technical problems themselves.